Which package extracts a contract's text when the summarization service is written in Rust or PHP? Anthropic's legal summarization examples turn PDFs into text before sending them to Claude, and they pick `pdf-extract` for Rust and `smalot/pdfparser` for PHP. A Java team would see `org.apache.pdfbox:pdfbox`, a C# team `PdfPig`, and a Go team `github.com/ledongthuc/pdf`. The remaining choices are `pdf-parse` in TypeScript, `pdf-reader` in Ruby and `pypdf` in Python.